**How Netflix's AI strategy maps onto the four topics of an Anthropic webinar**

Anthropic's on-demand webinar "Scaling AI Agent Development at Netflix: Production Insights with Claude Sonnet 4.5" takes a single company as its case. Netflix has more than 3,000 developers, and the session examines how AI-powered productivity is scaled across them. Engineering leaders from Netflix present alongside members of Anthropic's Applied AI team.

The session's description summarizes Netflix's approach in one statement: the company's internal AI infrastructure strategy delivers quality context, and it does so through centralized infrastructure, configuration management and rigorous evaluation frameworks. Two of the webinar's four announced topics correspond closely to that statement. The first, Netflix's AI infrastructure strategy, concerns how the company prioritizes internal AI capabilities and scales them across a 3,000+ developer organization. The second, titled "Evaluation frameworks that work," concerns measurement: how Netflix measures model performance, how it measures developer productivity, and how it drives continuous improvement.

The remaining two topics turn to the model and to the developers who use it. One covers Claude Sonnet 4.5 capabilities, which Anthropic's listing presents as model features enabling reliability and performance. The other, developer experience transformation, is described as "Moving beyond operational assistant bots."

Evaluation therefore appears twice in the description, once as one of the three means by which Netflix delivers quality context and once as a topic in its own right.